**Q: Surely the browser toolset's overhead already covers my other tools in the same request? I've also got bash and a custom function of my own.**

It doesn't. On the Claude API, each tool used alongside browser use keeps its own token cost, whether that is computer use, bash, the text editor or a tool you defined yourself. The same holds for computer use: bash and text editor tools add their costs separately.

On Claude 4.7 and later models and Claude Mythos Preview, the bash definition adds 325 input tokens and `text_editor_20250728` adds 974. On Claude 4.6 and earlier models, those numbers are 244 and 745. Your custom function consumes tokens through its name, description and schema in the `tools` parameter. All of this stacks on the `browser_toolset_20260801` overhead.